No self-view appears in the video app that Nadia supports for a chain of driving schools. The C# side looks fine, so she wants to trace what the middle layer is supposed to do.

For a WinForms app, the Zoom plugin's UI Integration Guide for Zoom Video SDK Windows (in anthropics/knowledge-work-plugins) describes four steps in the C++/CLI layer, the bridge between C# and the native SDK:

1. It creates the native SDK with `CreateZoomVideoSDKObj()`.
2. It creates a `VideoPreviewHandler` holding `gcroot<ZoomSDKManager^>`, a reference from native code to the managed wrapper.
3. It starts a Raw Data Pipe subscription, the rendering route in which the app draws the video itself.
4. On each `onRawDataFrameReceived` callback, it converts the frame from YUV to RGB and fires the `PreviewVideoReceived` event.

Nadia can check these in order, since the C# form gets its bitmap only from the event fired in the last step.